**Absolute pixel coordinates in Claude vision prompts**

Absolute pixel coordinates are positions counted in image pixels, and they are the format Claude handles best when locating regions through the Claude API. The prompt should request them explicitly:

```text
Return the bounding box of each table as [x1, y1, x2, y2] (top-left and bottom-right corners) in pixel coordinates.
```

Normalized coordinates, meaning values mapped onto a fixed range such as `0` to `1000`, are a format Claude does not work well with. An application that needs normalized values should compute them in its own code from the pixel values.